The `aws:PrincipalAccount` exception, added to a resource control policy (RCP) Deny statement for Enterprise Frontier Safeguards customer-owned storage on Amazon S3 (beta), is account-wide:

```json
"aws:PrincipalAccount": "804820989669"
```

Placed under `StringNotEqualsIfExists`, this line exempts every principal in Anthropic's AWS account, for every action and every resource that the statement covers. A narrower exception should be enough. However, Anthropic has seen **Test setup** in the Claude Console pass only with the account-wide version.